**Q: My landing page says we're the "fastest" option and compares us with a rival. What would Anthropic's brand review skill make of that?**

Both lines touch legal flags in the `brand-review` skill from Anthropic's Marketing plugin. The skill defines unsubstantiated claims as superlatives such as "best", "fastest" or "only" used without evidence or qualification, so "fastest" would qualify if nothing backs it up or limits it. Comparative claims are comparisons to competitors that could be challenged, which may describe the line about your rival. A related flag, missing disclaimers, concerns financial claims, health claims or guarantees that may need legal disclaimers. The skill tells Claude to check all three whether or not brand guidelines are configured.